**Worked example: one admin, three managed MCP servers, and file transfers in Claude Desktop on 3P**

Since Anthropic's announcement of December 16, 2026, Claude Desktop on third-party (3P) has been able to send files to the HTTP servers among an organization's managed Model Context Protocol (MCP) servers and to save the files those servers return. Consider a hypothetical admin whose `managedMcpServers` list holds three http servers, called here A, B and C. A team wants Claude to send files to server A and keep what server A sends back.

The admin starts with the app version. The feature requires Claude Desktop 19.28495.1 or a later release, so an installation on an earlier version does not have it.

Next comes scope. The team cares only about server A, but the setting for sending, `mcpFileUploadsEnabled`, would cover A, B and C together. The setting for saving, `mcpFileDownloadsEnabled`, has the same reach: it applies to every http server in `managedMcpServers` at once.

Two outcomes follow from that reach:

- **The admin trusts A, B and C.** The setup meets the condition for turning the settings on. With both enabled, Claude can send files to any of the three servers and save files from any of them.
- **The admin trusts A and B but not C.** The condition is not met, even though nobody asked to use C. Either setting is meant only for setups where admins trust each of the http servers, so this admin leaves both off.